**The exception in non-promptable offerings**

A non-promptable Enterprise Frontier Safeguards (EFS) offering on Claude Platform can generally serve all its end customers (your own customers) under one user profile marked as non-promptable. The exception is anyone who stores their own safety data and reviews their own Safety Cases. Two requirements attach to such a customer. They must be eligible, and the shared profile can't cover them, so you create a separate user profile for each one.